A platform engineer, Ravi, keeps getting the same message: "Claude can't see our new service." His team creates a GitLab project every few weeks, and each time he opens the new project and adds Claude's account as a member by hand.

With Claude Tag's GitLab connector, Claude works through a dedicated GitLab account and reaches the groups or projects where that account is a member. Membership can be granted per project or per group. Granting it at the group level is usually simpler than adding the account to projects one at a time, and new projects in that group become reachable without another grant.

Ravi adds the account once as a member of the GitLab group that holds the services. He picks the lowest role that covers what Claude should do there, because the role determines which API calls succeed.